# The Domain Reference File Template in Anthropic's Data Analyst plugin

Anthropic's Data Analyst plugin, published in the GitHub repository anthropics/knowledge-work-plugins, contains a skill named data-context-extractor. One of that skill's reference files is the Domain Reference File Template, stored at `data/skills/data-context-extractor/references/domain-template.md`. The template is used to create a reference file for one specific data domain, such as revenue, users or marketing.

The template is written in Markdown and built from bracketed placeholders such as `[DOMAIN_NAME]` and `[TABLE_1_NAME]`, which the author replaces with real content. Its sections appear in this order:

1. Quick Reference
2. Key Tables
3. Key Metrics
4. Sample Queries
5. Common Gotchas
6. Related Dashboards, included only if applicable

Quick Reference opens the file and has three parts. Business Context gives 2-3 sentences on what the domain covers and its key concepts. Entity Clarification handles terms that have more than one meaning. Standard Filters holds a SQL WHERE clause that queries in the domain should always apply:

```sql
WHERE [STANDARD_FILTER_1]
  AND [STANDARD_FILTER_2]
```

Key Metrics is laid out as a table with the headings Metric, Definition, Table, Formula and Notes, so each metric is recorded with what it means, the table it comes from, how it is calculated and any caveats. The optional Related Dashboards section at the end is also a table. Its headings are Dashboard, Link and Use For, giving each dashboard's name, its URL and a description of what to use it for.